**Telling where a Claude Code hook came from and how it is built**

A hook's origin shows up in Claude Code telemetry as one of six values, `"pluginHook"`, `"policySettings"`, `"flagSettings"`, `"localSettings"`, `"projectSettings"`, or `"userSettings"`, stored in `hook_source`. Its implementation is `"agent"`, `"http"`, `"mcp_tool"`, `"prompt"`, or `"command"`, stored in `hook_type`. The event type it attaches to, `"PostToolUse"` for example, is `hook_event`. Seeing the matcher string in `hook_matcher` takes two things: the hook must have a matcher, and `OTEL_LOG_TOOL_DETAILS=1` must be set. The OpenTelemetry event that carries these attributes is `claude_code.hook_registered`.